**Revising a tool with `tool_addition` and `tool_removal`**

`tool_addition` and `tool_removal`, under the Claude API beta `mid-conversation-tool-changes-2026-07-01`, can be combined into a strict append-only way to revise a tool. It takes three steps:

1. Declare the revised tool under a new name with `defer_loading: true`.
2. Announce the new name with `tool_addition`.
3. Withdraw the old name with `tool_removal`.

The new name is needed because `tool_addition` works by reference and cannot change a description under the same name. The approach is relevant on models with preserved thinking, such as Claude Fable 5.1, where thinking blocks are validated against the conversation that produced them.